A staff engineer who saved custom compaction sizes for several models opens Claude Code and meets a one-time prompt titled **Autocompact now defaults to 400k tokens**. She is willing to try the cheaper default but isn't sure which button spares her other sizes. The prompt asks which native 1M models should use `auto`, the auto-compact window Anthropic tunes per model, which is 400K on current native 1M models such as Sonnet 5 and later and Opus 4.7 and later. **Apply (all models)** moves all of those models to `auto`, and she loses the sizes she saved for them. **Apply** for the current model only moves just that model to `auto`. The others keep their saved size, or get 1M saved if they were on `auto`. To try one model first, she picks the current-model option.